A team running an application on a legacy model such as Claude Sonnet 5 (`claude-sonnet-5`) has to know where that model stands in its lifecycle and what has been committed about its retirement. For Claude Sonnet 5, which remains available, June 30, 2027 is the earliest that retirement can happen. To check status and retirement commitments for any Claude model, the team goes to https://platform.claude.com/docs/en/about-claude/model-deprecations, the Claude Platform page named "Model deprecations".